**A pairing session: C# middleware on Microsoft Foundry**

Two engineers were reviewing a C# service that calls the Messages API with the Anthropic SDK and was about to move from the Claude API to Microsoft Foundry.

"Do our handlers survive the move?" Priya asked. Handlers are how the C# SDK registers middleware, the code that runs before each request is sent and after its response comes back.

Tomas said middleware is available for the Messages API on Microsoft Foundry with all models. The same holds on Amazon Bedrock, Amazon Bedrock (bedrock-runtime) and Claude Models on Google Cloud (Google managed).

"And the Managed Agents prototype?"

That was a separate matter, he said. Middleware for Managed Agents is in beta, for all models, on the Claude API, Claude Platform on AWS and Claude Models on Google Cloud (Anthropic managed). Those three also have it available for the Messages API with all models. On Foundry, the Messages API is the one to plan around.

Priya turned to ordering. The client was created with `Handlers = [first, second]`, a logger in the first position and a timer in the second. She traced a request aloud: the logger's "before" code, the timer's "before" code, then the timer's "after" code, and finally the logger's "after" code.

"So the logger wraps the timer," Tomas agreed.

Her last idea was to take the timer off the client and add it only to the report-generation request, assuming it would land behind the logger.

Tomas stopped her. Other SDKs append that way, but C# has you set a whole new list of handlers for that request, and the list's order is the running order. To reproduce her four steps, the per-request list should name the logger and then the timer.